**Getting the result of an interrupted call in Claude Code**

A call that Claude makes in Claude Code can be stopped partway, leaving nothing returned. Getting the missing result means telling Claude to run that call once more, a step meant for cases where the result is still wanted. Claude Code marks the situation with the text `This call was interrupted before it returned a result`, so that line is the cue to decide on a rerun.